**Trying a server in Claude before directory submission**

Before an MCP server goes to Claude's Connectors Directory, its author should run it inside Claude itself. The way to do that is to add the server as a custom connector, open a conversation, and call every tool the server offers rather than a sample of them. The developer portal later asks the author to confirm that this was done, in the step named **Test & launch**.